**Claude Whiteboards: An Overview**

Claude Whiteboards is a shared board on which a team and Claude brainstorm together. Anthropic's Claude changelog announced it on November 10, 2026, as available in beta. The changelog entry files it under the product Claude and the feature Artifacts.

The defining trait of the feature is that there is one board. Teammates and Claude work on the same surface. The image in the announcement shows this arrangement with two sticky notes on a shared whiteboard, one written by a person named Theo and one by Claude, along with reaction stickers.

Input does not have to arrive tidy. A person can talk through a messy plan out loud, and Claude can lay it out as a timeline with owners and dates.

A board is also a starting point for other work. Once the team is done, Claude can turn the board into a doc or a deck. The alternative is to take the board into another tool and carry on there, and the announcement names three destinations: Lucid, Miro, and Vani by Zoho.

As announced, the beta covers all paid Claude plans and runs on web, desktop, and mobile.